Among the default high-risk flags in the termination-review skill of Anthropic's employment-legal plugin, three concern how the employer has handled things. Thin documentation in a performance termination, meaning no PIP (performance improvement plan), written warnings or documented feedback, creates what the skill calls a "Why now?" problem. The comparator flag signals disparate treatment when someone else does the same thing and is not terminated. The contract/handbook promise flag signals breach when an offer letter, handbook or other writing promises a process that isn't being followed.